**Decision guide: does App Attest suit this app?**

App Attest authenticates iOS and macOS apps that send requests to the Claude API straight from the device. Apple's service vouches that each installation is an authentic, unaltered build, and Anthropic responds with a temporary token billed to your workspace. The appeal is operational: there is no key inside the app and no proxy to maintain. The questions below show whether it fits.

**Where do requests go?** They must go to `api.anthropic.com`. App Attest authentication is unavailable for any other destination.

**Which operations does the app perform?** An App Attest token can send messages and count tokens, and nothing else. Each token is limited to your workspace and expires after 1 hour. An app that needs other Claude API operations cannot perform them with this token.

**Which models does it need?** Any Claude model offered to all customers is allowed. Relaxed safeguards and special-access models, Claude Mythos models among them, are not. Membership in the Cyber Verification Program or a comparable program does not change this, because anyone can install the app.

**Does behavior depend on who the user is?** Tokens say nothing about the person holding the device. App Attest identifies the app only, so per-user logic is the app's job.

**Can the project accept beta software?** Apps use App Attest through the Claude for Foundation Models Swift package. It is in beta, depends on the OS 27 betas, and might see API changes before the beta ends.

A writing assistant that sends prompts to a generally available model at `api.anthropic.com`, and whose team can build on the OS 27 betas, passes these checks.